IDC integrated Claude as part of its Quanta platform and also rolled Claude out across its own business, according to an article dated Oct 28, 2026. The article is titled "IDC brings Quanta into Claude and adopts Claude across the company" and appeared on Anthropic's Claude enterprise announcements page.